**Design note: data lifetimes in Claude Managed Agents**

Claude Managed Agents is in beta behind the header `managed-agents-2026-04-01`, on four platforms: the Claude API, Amazon Bedrock, Claude Platform on AWS, and Claude Models on Google Cloud (Anthropic managed). Its sessions are stateful resources, which means that transcripts persist until you delete them. A design built on the product should account for each kind of stored data separately.

| Data | Lifetime |
| --- | --- |
| Session history | Until you delete the session; archiving preserves it |
| Sandbox state | 30 days after the sandbox is created |
| Files the session produced | Removed when the session is deleted |
| Files you uploaded | Remain until deleted separately |
| Memory stores | Remain until deleted separately |
| Vaults | Remain until deleted separately |

Several design rules follow from the table. Anything worth keeping must be saved ahead of deletion: download produced files, and use the events API to copy events into your own logs. Deletion is not available while a session is `running`. Removing a session does not remove uploads, memory stores, or vaults, so a full cleanup has additional steps for those.

Eligibility for data programs is limited at present. Managed Agents is not currently eligible for coverage under a HIPAA Business Associate Agreement (BAA). It is not eligible for Zero Data Retention (ZDR) either, with one exception: self-hosted Managed Agents under Legacy ZDR.